**Keeping figures, instructions and memory after leaving the Claude Science app**

Researchers who want their old conversations, figures, PDFs and project instructions in Claude get them by adding their projects from the standalone app to Claude Science (beta) in Claude. Project memory travels along too, and a saved file keeps the record of how it was produced if the app stored one. HIPAA compliance changes this: when an organization has it enabled, memories (including project memory), skills and Specialists don't move, and printed code output appears only where transferred content happens to repeat it.